**Q: I'm adding a "disable thinking" checkbox to our internal Claude playground. Safe to show it for every model?**

Don't assume so. Whether thinking can be turned off depends on the Claude model, and so do the effort levels at which turning it off is possible. Check each model your playground offers against Anthropic's listing of thinking types by model, and take the selected `effort` level into account along with the model.

Omitting the `thinking` parameter isn't a universal off switch either. On Claude 5 and later models and Claude Mythos Preview, a request without it runs with thinking on. On other models, the same request runs with thinking off.